The message fragment `` `tool_use` ids were found without `tool_result` blocks immediately after `` has two possible causes in the follow-up to a mixed `tool_use` response, one where the Claude Messages API returned client tool calls alongside a waiting server tool. Either a `tool_result` block is missing for a client call, or text or other content was placed before the `tool_result` blocks. Both come back as the same 400 `invalid_request_error`, so check for each.